The food bank network's sites live at `example.com`, `north.example.com` and `stock.north.example.com`. A volunteer developer wants Claude to read all three and is unsure how many hostnames the rule needs.

Two will do. The rule is an allow entry in the Claude Tag API (beta, Claude Enterprise organizations only), and its `hosts` list treats exact names and wildcards separately. `*.example.com` matches every host under `example.com` however deeply nested, so it covers both subdomains, but it excludes `example.com` itself. The plain form `example.com` matches that single host and nothing beneath it.

```json
{
  "match": {"hosts": ["example.com", "*.example.com"]},
  "action": {"type": "allow"}
}
```

Each host is written bare. A scheme such as `https://`, a port or a path can't be part of it; ports and paths have their own fields, `ports` and `path_patterns`.